**Telling an agent which options a script takes**

Tomás wrote a report generator for his finance team's skill. Its options live only in his head, and he is thinking of making it print a five-page manual on request.

In Agent Skills, `--help` output is the primary way an agent learns the interface of a bundled script. It should hold a brief description, the available flags and usage examples:

```
Usage: scripts/process.py [OPTIONS] INPUT_FILE

Process input data and produce a summary report.

Options:
  --format FORMAT    Output format: json, csv, table (default: json)
  --output FILE      Write output to FILE instead of stdout
  --verbose          Print progress to stderr

Examples:
  scripts/process.py data.csv
  scripts/process.py --format csv --output report.csv data.csv
```

Five pages would be too much. The text enters the agent's context window next to everything else the agent is working with, so Tomás should keep it concise.